**To fetch the Messages usage report via Google Cloud (Anthropic managed), I just put my Anthropic API key in the header like usual, right?**

Not for that route. Anthropic's Google Cloud (Anthropic managed) example for Get Messages Usage Report authenticates with a Google access token rather than an Anthropic API key. The `gcloud` command-line tool prints the token, and the shell inserts it as the bearer value:

```bash
-H 'anthropic-version: 2026-10-21' \
-H "Authorization: Bearer $(gcloud auth application-default print-access-token)"
```

The version header, `anthropic-version: 2026-10-21`, is identical to the one in the `api.anthropic.com` example, where the bearer value is `$ANTHROPIC_API_KEY`. Get Messages Usage Report (`GET /v1/organizations/usage_report/messages`) is part of the legacy Usage and Cost API, and `GET /v1/organizations/analytics/usage` in the Usage and Cost Analytics API is the choice for new integrations.